**Plugin bundles that Anthropic isn't looking at**

A plugin bundle for the Claude directory may have been started and never sent in. Anthropic hasn't received it, and the developer moves it forward with **Continue submission**; the developer portal labels this state **Draft**. A different case is a plugin bundle that has neither a pending review nor a listing and needs no step from the developer or from Anthropic. The portal calls that one **Withdrawn**.